"We reuse the same instructions on every request, so storing them must make us faster," reasons the developer of a restaurant menu translator on the Claude API. She has already written the improvement into her sprint notes.

The feature she means is caching, and the logic is partly right. Time to first token, the delay before a response starts, is a model-dependent floor plus the time to read whatever part of the prompt isn't cached. Caching therefore targets a real piece of the wait. It is still not a guaranteed latency win, because its gain in seconds can be too small to see.

She should time cached and current versions side by side in one run, on the same menus, and confirm with an eval that quality held. If the difference falls inside the noise, the honest result is "can't tell."